An AV technician helping at an Agent Battle session needs to put the game on the projector. The presenter also asks her which player in the Minecraft world is the automated one and which port the commands go to.

One file answers all three questions. In the Agent Battle bot server, part of the anthropics/cwc-workshops repository, `bot.js` runs the mineflayer bot, which connects to Minecraft under the name "claude". The same file runs an Express HTTP API on port 8088, where `GET /state` and `POST /action` are served, and a viewer on port 3007. It is started with:

```bash
node bot.js &
```

For the projector, she opens http://localhost:3007 and watches the bot move, for example walking to a tree and punching it. The presenter's commands go to `localhost:8088`.